JSON-only prompting is a known caveat of search results in the Claude API, the feature in which `search_result` blocks carry developer content for Claude to cite. With citations enabled, supported models such as claude-opus-5 normally cite that content automatically. If the prompt asks for only JSON, however, the response might contain few citations or none, and having `"citations": {"enabled": true}` on every block does not rule this out.